**The invariants of validate-plugins: names, descriptions and sources**

The validate-plugins composite action in the GitHub repository anthropics/claude-plugins-community checks a Claude plugin marketplace against `claude plugin validate` and against a static set of its own rules, called invariants. Each invariant has a code, from I1 to I11, and step 11 of the action applies them to the full marketplace file. They are shape-agnostic: the action applies them to whichever fields are present on an entry's `source`, so a new source kind added by the Claude Code CLI is hardened automatically.

Several invariants govern how entries are named and listed. I1 requires the `plugins[]` array to be alpha-sorted by `name`, and I2 forbids two entries from sharing a `name`. I11 constrains the name itself, which must match `^[a-z0-9][a-z0-9-]{1,63}$`.

The human-readable text has its own rules. Under I3, a `description` runs from 10 to 2000 characters and has no leading or trailing whitespace. I10 covers both `name` and `description` and forbids hidden Unicode, meaning zero-width characters, the BOM and bidi controls.

Two invariants concern where external code comes from. I4 requires `source.url` or `source.repo` to match `^https://[A-Za-z0-9./_-]+$` or to take the `owner/repo` form. I5 requires every external source to carry a `sha` of 40 lowercase hex characters, although plugins named in the `sha-exempt` input may omit `source.sha`; a malformed SHA still fails.

Severity varies among these rules. The `warn-invariants` input defaults to `"I1 I3 I5 I8"`, and the codes listed there are treated as WARN instead of ERROR.